An IT administrator named Joon has been asked by the marketing department to look over an add-on for Claude that keeps the company's writing consistent. Before replying, he wants a short inventory of the skills it contains and the job each one does.

The Brand Voice plugin in the Claude marketplace includes three skills. The `brand-voice-enforcement` skill applies brand guidelines to content creation. The `discover-brand` skill orchestrates autonomous discovery of brand materials across enterprise platforms such as Notion, Google Drive and Slack. The `guideline-generation` skill builds brand voice guidelines from source materials. Between them, the three skills cover finding the materials, writing the guidelines and applying them. Joon should know that the plugin lists its commands and its agents separately from these three skills.